Self-hosted sandboxes for Claude Managed Agents let tool execution run in an environment that the developer operates. The feature is in beta, and its beta header is `managed-agents-2026-04-01`. Three platforms offer it, each at beta status: the Claude API, Claude Platform on AWS, and Claude Models on Google Cloud (Anthropic managed). The Google Cloud offering carries one extra condition: you write your own worker, the process that claims work for the environment, and that worker calls the Environments Work endpoints.